# Design note: moving claim triage to the Batch API

**Context.** An insurance agent built on the Claude API investigates claims through a multi-turn tool loop. Not every claim needs that treatment, and nobody waits on the first sorting step in real time.

**Decision.** Run the initial triage pass through the Batch API on the Claude Platform, and keep the tool-using agent on synchronous calls.

**Why batch lowers cost.** The requests send and generate the same tokens as before. What changes is delivery: the set is processed asynchronously within 24 hours, and in exchange every token bills at 50% off. Prompt caching, the reuse of already processed tokens, still works for requests inside a batch, so the two discounts combine.

**Why only triage.** A batch request is single-shot and can't run a tool loop partway through the batch. Triage suits that limit, because it is one fast read per claim that decides which claims go on to the full agent.

**Sketch in Anthropic's Python SDK**, where `EVAL_CLAIMS` is the list of claims and `TRIAGE_PROMPT` is the triage instruction:

```python
batch = client.messages.batches.create(
    requests=[
        {
            "custom_id": c["id"],
            "params": {
                "model": MODEL,
                "max_tokens": 1024,
                "system": SYSTEM_PROMPT,
                "messages": [
                    {
                        "role": "user",
                        "content": f"Claim {c['id']}: {c['summary']}\n\n{TRIAGE_PROMPT}",
                    }
                ],
            },
        }
        for c in EVAL_CLAIMS
    ]
)

while client.messages.batches.retrieve(batch.id).processing_status != "ended":
    time.sleep(10)

for res in client.messages.batches.results(batch.id):
    if res.result.type == "succeeded":
        print(res.custom_id, res.result.message.usage)
```

**Trade-off accepted.** Triage results may take up to 24 hours to arrive, so interactive work stays out of the batch.